**Why does my dictation stop message say 15 seconds when my coworker's says 60?**

*We both dictate in the Claude Code VS Code extension. Mine shows "Dictation stopped: no speech recognized for 15 seconds", and hers mentions 60 seconds. Is one of us misconfigured?*

You are seeing wording from different versions. Before Claude Code v2.1.332, the VS Code extension reported these two stops as `Dictation stopped: no speech recognized for 15 seconds` and `Dictation stopped at its 2-minute limit`. From v2.1.332 on, the messages read `Dictation stopped: no speech recognized for 60 seconds` and `Dictation stopped at its 10-minute limit`. Those longer limits apply while the panel is visible. Once the panel is hidden, a recording ends after 15 seconds without recognized words, or two minutes after hiding it.